`Assistant` turn prefilling lets a Claude API developer supply the first characters of the response in the format they want. It has two effects: it bypasses the friendly preamble that Claude might otherwise write, and it enforces the developer's structure. Support is limited by model. Claude 4.6 and later models do not support prefilling, and neither does Claude Mythos Preview; on those, structured outputs (where the model supports it) or system prompt instructions take its place.